**Q: Our quality dashboard from the Claude for Manufacturing plugin says "3 open". I'm assuming that only counts NCRs we ran through the plugin, not everything the plant has open. Correct?**

Correct, and the page says so itself. The Quality Register, which is the plugin's dashboard of NCRs (nonconformance write-ups), always opens with this banner:

> *Tracks NCRs run through this plugin since [date of the oldest record]. Not your full quality library.*

The banner comes first on every version of the page. The plugin's live-dashboard rules give the reason: a manager who reads "3 open" will assume that figure is every open NCR, and the banner is what stops that assumption. The date shown is the date of the oldest record in the register.